A gateway that removes Claude Code's `cache_control` markers, which mark request content for prompt caching, while still returning success causes the entire conversation history to bill as uncached input on every turn. The same loss occurs with a gateway that converts block-form system content to a plain string, because that conversion drops the marker too.